`list_cost`, as reported for a Claude Managed Agents session, is the session's spend at public list rates rounded to the nearest cent, so it can differ from the exact amount by up to half a cent in either direction. Enforcement of the session budget compares exact amounts. As a result, a session whose reported `list_cost` equals its cap may not be paused yet. Clients should treat `stop_reason: budget_reached`, or the 400 returned for a `user.message`, as the signal that the cap was reached.